The `limits` array sent to Set Workspace Rate Limits, in Claude Platform's Rate Limits API, is processed in two stages. First the API validates every `{type, value}` entry without changing anything; a single invalid entry makes the whole request fail with a 400 error and leaves all limits untouched. Once validation passes, the entries are applied one at a time. Should one of them fail during this second stage, the request returns an error, and the entries that came before it remain in place. Claude Platform on AWS doesn't support setting workspace rate limits.